**Q: If I fill in Allowed domains on a Claude Code cloud environment, that list replaces the built-in one, doesn't it?**

It adds to it by default. At **Limited** network access, sessions reach the default allowlist (package registries, GitHub, and cloud SDKs) as well as your listed domains while **Allow package managers** is checked. Clear that checkbox to exclude the default allowlist. Traffic that doesn't go through the allowlist, such as GitHub through its separate proxy, still gets through.

Be careful in an organization-shared environment. Clearing the checkbox there can also drop MCP connectors whose hosts aren't listed, and checking it again may not bring them back. To keep a connector, an Owner adds its server URL's host to **Allowed domains**, and sessions that start afterward get it.